**Ready-made scripts and how to refer to them in a Skill**

A ready-made script in an Agent Skill, such as `validate_form.py`, handles a deterministic operation so that Claude does not have to generate the code itself. After writing one, the author makes clear what Claude should do with it. "Run `analyze_form.py` to extract fields" tells Claude to execute the script. "See `analyze_form.py` for the extraction algorithm" tells Claude to read it as reference. For most utility scripts, execution is the preferred use.